Turning the separate outputs of Skills 1-7 into one cohesive narrative takes about 3-5 days in the Bio-Research plugin's problem selection workflow. Three communication materials come out of it: a 3-slide presentation, a 1-page summary and a 1-minute elevator pitch script. The researcher also writes an Integrated Project Plan of 4-6 pages and sets up living documents meant for continued use, among them the decision tree and risk matrix. Anthropic's scientific-problem-selection skill calls this Skill 8, Integration and Synthesis, and places it as Phase 9 of the Skill 9 Meta-Framework.